**Q: The IAM example I found uses `serviceAccount:` as the member. I'm just a person prototyping on my own machine with Claude Models on Google Cloud (Anthropic managed). What do I write for myself?**

Use the `user:` prefix with your Google account's email address, and grant `roles/claude.user` on the project:

```bash
gcloud projects add-iam-policy-binding my-project-id \
  --member="user:you@example.com" \
  --role="roles/claude.user"
```

Swap `my-project-id` for your real Google Cloud project ID and `you@example.com` for your own address. You need permission to change the project's IAM policy to run this command. The role is what your account needs to call Claude Models on Google Cloud (Anthropic managed) during local development, together with Application Default Credentials for the same account.